**`content_block_start` as the carrier of code execution results**

`content_block_start` does more than open blocks in a streamed Claude API response: for the code execution tool, one such event delivers an entire result block, after a pause while the command runs. For Bash, the block is a `bash_code_execution_tool_result`. Its `tool_use_id` matches the call, and its `bash_code_execution_result` holds `stdout`, `stderr`, `return_code` and `content`.

```sse
event: content_block_start
data: {"type": "content_block_start", "index": 2, "content_block": {"type": "bash_code_execution_tool_result", "tool_use_id": "srvtoolu_xyz789", "content": {"type": "bash_code_execution_result", "stdout": "   A  B  C\n0  1  2  3\n1  4  5  6", "stderr": "", "return_code": 0, "content": []}}}
```